An events company's admin panel has a "Remove" button for projects from past conferences. A coordinator clicked it more than once, saw "nothing was deleted" on the last try, and asked the developer to open a support case.

A check comes first. The button calls the Compliance API's `DELETE /v1/compliance/apps/projects/{project_id}` on a project in the new projects experience. That call, like `DELETE /v1/compliance/apps/chats/files/{claude_file_id}` on one of the project's files, can fail with a 503 whose `error.details.error_code` is `deletion_not_run` or `organization_data_location_unknown`. The failed request deleted nothing, but an earlier call might already have deleted the project.

The panel should therefore check whether the project is already gone. If the content still needs to be deleted, the developer contacts the Anthropic representative and includes the `request-id` response header. A `deletion_not_run` response with `x-should-retry: true` can also be retried with exponential backoff, while `false` means no retry.